**Judging a photography contest entry for authenticity**

Contest organizers who ban machine-made entries might consider asking Claude Haiku 4.5 to vet each submission. Its answer could be incorrect in either direction, because telling an AI-generated picture from any other is something Claude cannot determine. The organizers therefore should not rely on it for spotting synthetic or fake work. This is the AI-generated images limitation, one of the listed limits of Claude vision.